**Reading exit status 0, 1, or 2 from an egress test**

After testing the egress rule on a self-hosted Claude Code runner, the exit status tells you where to look. Status 0 means all checks passed. With status 1, at least one line begins with `FAIL`, and that line names the check; outside the rule, such lines for open paths are normal. Status 2 means the test stopped on its own setup, for example a value left unset or a program not installed. These codes come from `egress-check.sh`, the egress check script for the self-hosted Agent Proxy (public beta), which writes a `PASS` or `FAIL` line for each check.